**Q: We own a published connector listing and want to try auto-connect on its real URL before Anthropic marks it. Possible?**

Yes, from the organization that owns the listing. Until a listing is marked as supporting Enterprise Managed Auth (or the feature is enabled for your organization), a connector at its URL has no **Auto-connect** row in Claude, so you reach the setup through the developer portal:

1. Add the connector to the organization that owns the listing.
2. Open the listing in the developer portal at https://claude.ai/directory/manage.
3. On the **Auto-connect** card, click **Set up auto-connect** next to **Test in your organization**.

The setup then opens. As with any end-to-end test of Enterprise Managed Auth, use a Team or Enterprise plan organization and sign in as an Owner or Primary Owner.